**Q: Give me the egress gateway to-do list for Kubernetes, self-hosted Claude Managed Agents 0.17.0 to 0.20.0.**

For upgrades from 0.17.0 or earlier:

1. **Memory:** Set `egress.gateway.resources.limits.memory` to `1Gi` if you pass `--reuse-values` or if your sandbox values file sets a lower limit. With less, the gateway can run out of memory and cut off your sandboxes.
2. **IPv6 ranges:** If you set `egress.gateway.internalCIDRs`, delete its IPv6 entries, because the chart refuses them.
3. **Reachability:** In that same case, confirm that the gateway reaches the Kubernetes API, DNS, and your server without that list.

The move to 0.20.0 also requires a self-signed certificate authority for the gateway, which doesn't start otherwise.